**curl for archiving a vault credential**

*Need a curl command to archive a vault credential on api.anthropic.com.*

This command calls the Claude API's beta Archive a Credential endpoint:

```bash
curl https://api.anthropic.com/v1/vaults/$VAULT_ID/credentials/$CREDENTIAL_ID/archive \
    -X POST \
    -H 'Content-Length: 0' \
    -H 'anthropic-version: 2026-10-21' \
    -H 'anthropic-beta: managed-agents-2026-04-01' \
    -H "Authorization: Bearer $ANTHROPIC_API_KEY"
```

Set `VAULT_ID` to the vault containing the credential, `CREDENTIAL_ID` to the credential you are archiving, and `ANTHROPIC_API_KEY` to your API key, which travels as a bearer token in the `Authorization` header. No body is sent, and the request declares `Content-Length: 0`. A 200 response holds the credential object, without its sensitive fields. Claude Platform on AWS and Google Cloud (Anthropic managed) use different URLs and authentication.